A travel agent planning tours wants Claude to run a search with results ordered for a particular country, then open a hotel's website and hand back the whole page as tidy text. The hotel's site renders its content with JavaScript.

The part of the Oxylabs Web API plugin for Claude that does this is `oxylabs-web-api`. It searches the live web and reads any web page through the Oxylabs Web API, working via its MCP tools; the plugin's connection goes to `mcp.oxylabs.io`. Search results are ranked for the target country, which matches the agent's first request. Full pages are returned as clean Markdown, a plain-text format with light markup, and JavaScript-rendered pages are included, which covers the hotel site. The agent gets `oxylabs-web-api` by adding the plugin, made by Oxylabs, from the Claude marketplace.